**Q: Could someone show me a concrete Claude API agent that needs clearing, compaction and memory all at once? The abstract descriptions blur together for me.**

The Claude Cookbook context engineering notebook (March 20, 2026, using `claude-sonnet-4-6`) has a research agent comparing model organisms. Reading eight ~40K-token documents produces roughly 320K tokens of mostly re-readable tool results, well into the range of context rot, where recall declines as tokens accumulate. That is a clearing problem: drop old results. The agent's running commentary plus user follow-ups form a long dialogue, a compaction problem: summarize it. Having Session 2 retain Session 1's finding that killifish is the shortest-lived vertebrate (4-6 months) is a memory problem: persist notes outside the window. Clearing and compaction require beta headers; memory does not.